Two symptoms in a Java application share one cause: the registered OpenTelemetry tracer provider gets no spans from the Anthropic Java SDK, or requests reach the Claude API without trace context. Behind either is a version conflict, in which some other dependency holds an OpenTelemetry library below 1.57.0. Resolve it by moving to 1.57.0 or a newer release of `opentelemetry-api`.